**Subscribed, but the project still isn't ready**

A newsroom developer is writing a script that tags archived articles by topic. The Marketplace purchase went through yesterday, so he expects his Google Cloud project to be able to call Claude. A colleague tells him something must be switched on first, but can't remember what.

Claude Models on Google Cloud (Anthropic managed), the Claude API operated by Anthropic, needs two services enabled on every project that calls it:

- `claude.googleapis.com` serves the API and defines the IAM permissions. Without it, calls fail.
- `anthropic-managed-claude.cloudpartnerservices.goog` is the Marketplace service. It attributes the project's usage to the subscription.

One makes the tagging script's requests possible, and the other ties that usage to what the newsroom bought. If the script later runs from a second project, that project needs both services too.